In most interactive Claude Code sessions, the mid-session question about continuing on a Fable model with usage credits stays open for as long as you take to respond. It can time out, though, in background sessions, split-pane teammate sessions, sessions that have Remote Control connected, and sessions inside an Agent SDK application like VS Code. The time limit in those cases defaults to five minutes and is called the `dialogExpiry` deadline.